# Troubleshooting: my Agent SDK hook didn't stop the write

**Situation.** A Claude Agent SDK application registers a `PreToolUse` hook (a callback that runs before a tool call) with the matcher `"Write|Edit"` to protect `.env` files, yet `.env` was written. The callback's check, in Python, looks like this:

```python
file_path = input_data["tool_input"].get("file_path", "")
file_name = file_path.split("/")[-1]
is_env = file_name.lower() == ".env"   # deny when True, otherwise return {}
```

**Cause 1: a different tool did the writing.** A matcher is a pattern that the SDK tests against the event's target, here the tool name. `"Write|Edit"` passes those two tools only. When Claude writes `.env` with a Bash command, the hook is never invoked. To block Bash writes to a file, use the sandbox configuration, which applies where the sandbox runs.

**Cause 2: the agent runs on Windows.** The check denies paths ending in `/.env`, whatever the letter case. On Windows `file_path` contains backslashes, as in `C:\project\.env`, so splitting on `/` does not isolate the file name and the Write or Edit call is not blocked.

**Cause 3: the callback returned `{}`.** An empty object is not a denial. It signals that the hook made no decision, and normal permissions then govern the call. This is what happens in cause 2, and in any other case where the condition fails to match.

**Related symptom: shell command hooks from settings files stopped running.** With default `query()` options, the SDK loads shell command hooks from settings files in addition to your callbacks. Setting `settingSources` in TypeScript or `setting_sources` in Python changes that: those hooks are kept only if the value includes the source that contains them. Add the missing source to restore them.